Claude Opus 4.8 finds bugs meaningfully better than prior models. In Anthropic's internal evals it scores higher on recall (the share of real bugs that get reported) and on precision (the share of reported findings that are real). A code-review harness, meaning the prompts and pipeline around the model, might still show lower recall at first if it was tuned for an earlier model. Such a drop is likely an effect of the harness and does not indicate a capability regression in Claude Opus 4.8.